**Q: I've been wondering what drew a firm like KPMG to Anthropic in the first place. Did anyone at KPMG explain the reasoning?**

Todd Lohr, KPMG US Vice Chair and Head of Client Technology & Innovation, did so in an interview Anthropic published on November 23, 2026. He said KPMG had followed Anthropic very closely since its founding, and that Anthropic's mission was intriguing from a partnership perspective because the two organizations "share a lot of the same values." Lohr tied this to trust, which he called foundational at KPMG. Clients expect it across the firm's core business of audit, tax, and advisory, he said, and it underpins confidence in the capital markets.